A wedding planner starts a conversation about a seating problem on her desktop in the morning, then leaves for a venue visit with only her Android phone. She wants to keep going without explaining everything again. The Claude Android app, which Anthropic announced on July 16, 2024, covers this case. Anthropic says the app works just like Claude on iOS and the web, and one of its features is multi-platform support: users can pick up and continue conversations with Claude across the web, iOS and Android apps. The planner can open the same conversation on her phone at the venue. If her assistant's work happens on an iPhone, the same continuity applies to that assistant's own conversations between iOS and the web.